**Is there anything in the Claude marketplace for Indian government data? I'd rather just ask questions than dig through tables.**

Yes, the listing to look for is MoSPI. Its short description in the Claude marketplace reads "India's official statistics via natural language," and it gives access to India's official government statistics through questions phrased in ordinary language. The listing page has an "Add to Claude" button, which opens in a new tab. The name is the abbreviation of the Ministry of Statistics and Programme Implementation, Government of India, which the listing names as the origin of all its data. MoSPI works through an MCP server that connects AI assistants to national datasets.